# Code review: "Add detail instruction to the Q&A prompt"

**Change under review (Python):**

```python
# v1
prompt = f"""
Please answer the user's question:

{question}
"""

# v2
prompt = f"""
Please answer the user's question:

{question}

Answer the question with ample detail
"""
```

**Author's description:** "The new line makes Claude's answers look better to me."

**Reviewer:** The edit is reasonable, but "looks better" is a subjective judgment. We can't know whether a prompt is effective until it has been evaluated with an objective method, and a prompt evaluation (eval) workflow exists to supply one. In that workflow, sample inputs are merged into the prompt, Claude's responses are scored by a grader, and the scores are averaged into one number per prompt version.

Adding a more specific instruction is exactly what step 5 of the workflow, "change prompt and repeat," describes. That step begins once a baseline score exists, so please score v1 first. Then send v2 through the entire evaluation pipeline again and put the two averages side by side.

For reference, the Claude Academy course on Claude with Amazon Bedrock uses this same pair of prompts in its example. There, v1 scored 7.66 and v2 scored 8.7, which suggested that "Answer the question with ample detail" helped across that example's three test questions. Those numbers belong to that example, so we need our own.

Once both versions have scores, we have two options. We can adopt whichever version performed best, or we can continue iterating to look for an even better approach and compare each new version's score with the earlier ones.

**Status:** Changes requested. Please attach the averages for v1 and v2.